Config files at a ticketed-events kiosk vendor get merged in layers. The base layer defines a `thinking` object with a `display` setting, and a new override for seat-label requests changes only its type so that Claude stops reasoning first. The merged object now has two keys.

That shape is wrong for the Claude Messages API. Thinking is the reasoning Claude does before it answers, and once `thinking.type` is `"disabled"` or `"between_tools"`, the `thinking` object takes no other field. The override should replace the whole object instead of merging into it. In the Python SDK, the argument to `client.messages.create` is one of these:

```python
thinking={"type": "disabled"}       # claude-haiku-5-5
thinking={"type": "between_tools"}  # claude-sonnet-5-5
```

The value must match the model, since a model accepts one of the two or neither. Claude Haiku 5.5 and Claude Sonnet 5.5 both allow it only at `high` effort or lower.